**How do I drop each test case into the same prompt in Python?**

I have many inputs and one set of instructions for Claude. What's a tidy way to combine them?

Write a function that fills a template and returns the messages list. The Claude Cookbook recipe "Building evals" (March 3, 2024) does it with an f-string, placing the variable inside XML tags:

```python
def build_input_prompt(animal_statement):
    user_content = f"""You will be provided a statement about an animal and your job is to determine how many legs that animal has.
Here is the animal statment.
<animal_statement>{animal_statement}</animal_statement>
How many legs does the animal have? Return just the number of legs as an integer and nothing else."""
    messages = [{"role": "user", "content": user_content}]
    return messages
```

The result is a list holding one `user` message, built once per test case.